A research engineer left Claude Code working on a long job and came back to find a helper agent frozen with no message. She also had a repeating task scheduled to wake up again and wanted a quick way to call it off.

Version 2.1.113 covered both problems. Subagents, the helper agents in a session, now fail with a clear error after 10 minutes if they stall mid-stream, instead of hanging silently. The same release improved `/loop`: pressing Esc cancels pending wakeups, and each wakeup displays as "Claude resuming /loop wakeup" so that its origin is clear.

On 2.1.113 or later, she sees an error once a stalled subagent reaches the 10-minute mark, and she stops an upcoming `/loop` wakeup by pressing Esc.